**The Modal demo in claude-quickstarts**

The Modal demo is an example in Anthropic's `anthropics/claude-quickstarts` GitHub repository, located at `managed-agents/self-hosted-sandboxes/modal/`. It runs managed-agent sessions in Modal Sandboxes, giving each session its own Sandbox, and a webhook from Anthropic is what starts them. Two Python files make up the demo. `modal_sandbox_webhook.py` is a Modal app that handles the incoming webhook, and `sandbox_runner.py` is the program that executes inside each Sandbox.